A freelance bookkeeper has seen cash forecasts arrive in chat as blocks of typewriter-style text with pipes and dashes, and she asks why this one is meant to appear as a proper grid.

The cash-flow-snapshot skill in Anthropic's small-business plugin tells Claude to present the forecast in its chat summary as a markdown table and not inside a fenced code block. The skill gives the reason: the chat surface renders markdown tables, while a fenced block shows up as raw monospace text. The table has this shape, with amounts carrying the business's currency code:

| Window | Expected | Low | High |
|---|---|---|---|
| 30-day net | AUD X,XXX | AUD X,XXX | AUD X,XXX |
| 60-day net | AUD X,XXX | AUD X,XXX | AUD X,XXX |
| 90-day net | AUD X,XXX | AUD X,XXX | AUD X,XXX |